**Blocking on prompt, post-tool, stop, config, and compaction events**

Nine Claude Code hook events share one JSON shape for blocking. The prompt events are `UserPromptSubmit` and `UserPromptExpansion`. The post-tool events are `PostToolUse`, `PostToolUseFailure`, and `PostToolBatch`. The rest are `Stop`, `SubagentStop`, `ConfigChange`, and `PreCompact`. A hook on any of them puts two keys at the root of its output rather than in `hookSpecificOutput`, as in `{"decision": "block", "reason": "Test suite must pass before proceeding"}`. This is the top-level `decision` pattern.